A value in Claude Code's `settings.json` is not always the one in effect, because three things can override it. An environment variable may win over its equivalent setting, though whether it does depends on the variable. A CLI flag like `--settings` or `--permission-mode` overrides the file for that session. Settings that your organization deploys, called managed settings, outrank all settings files and `--settings` values, with some exceptions.